A car-rental company's agent reviews damage reports across its fleet and calls the company's own mileage-history function for each vehicle. The developer coded the client to wait until the session pauses, then answer whatever calls have piled up. Vehicles sit unprocessed while the session looks busy.

In Claude Managed Agents (beta), this job is a workflow run, in which many agents work in separate session threads. One thread can be waiting on your client while the session still reports `running`. The idle with `requires_action` comes only when no thread is working, so a client that waits for it answers late.

Handle each `agent.custom_tool_use` event as it appears on the event stream. Check its `evaluated_permission`, run the function if the call is allowed, and send `user.custom_tool_result` right away. A run can create more than one thread for the same work, so make the function safe to call twice.